A customer-managed encryption key affects Compliance API local session transcripts only when it stops being usable. With a working key, transcripts of sessions on users' machines are delivered as usual. During any period when the key cannot be used, requests to the messages endpoint get 503 Service Unavailable instead of transcript content, while session metadata continues to be listed.